The retirement of Claude Haiku 3 took effect on April 20, 2026. From that date, all requests to the Claude API that named this model ID returned an error:

```
claude-3-haiku-20240307
```

For applications still relying on it, Anthropic recommended upgrading to Claude Haiku 4.5 as the replacement model.